**My upload handler checks that the path string starts with `/home/user/uploads/`. Good enough before I enable `file_upload`?**

Not yet. A string with that prefix can still contain `..` segments or pass through a symlink. For the Claude API's browser use tool (`browser_toolset_20260801`), enable `file_upload` only when your executor resolves each path, following symlinks and `..` segments, and accepts nothing outside a dedicated, allowlisted upload directory. That directory should hold only files meant for the task, and it shouldn't be the browser's download directory.

The strictness comes from where the paths originate. Claude writes them while it's reading untrusted pages, so an unrestricted implementation would let a malicious page direct the upload of any file the executor can read to a site the page controls. The member is disabled by default; leave it off until those checks are in place.